**Claude Desktop home (Claude for Government setting)**

**Claude Desktop home** chooses what Claude for Government members see in Claude Desktop 1.52386.0 or later, and Anthropic sets its default. The options are **Standard** (Chat and Cowork combined), **Simple** (Chat), **Chat only** (Chat without Advanced file analysis), **Off** (Code only), and **Separate settings**. Cowork is the feature for longer tasks that Claude works through on its own. **Separate settings** leaves the decision to the Chat, file analysis, and Cowork switches. Any other option the agency chooses overrides those switches, unless a level above has locked one.